**`anthropic.NewClient` (Anthropic SDK for Go)**

`anthropic.NewClient(...)` creates the client that a Go program uses to call the Claude API. Its arguments are options, such as `option.WithAPIKey("my-anthropic-api-key")`, which sets the API key. Options do not come from the `anthropic` package itself. They belong to `github.com/anthropics/anthropic-sdk-go/v2/option`, which needs its own import line.

```go
package main

import (
	"github.com/anthropics/anthropic-sdk-go/v2"
	"github.com/anthropics/anthropic-sdk-go/v2/option"
)

func main() {
	client := anthropic.NewClient(
		option.WithAPIKey("my-anthropic-api-key"),
	)
	_ = client
}
```